**Five mistaken assumptions about the Anthropic Terraform provider**

Each claim below is wrong for the beta `anthropics/anthropic` provider, which manages Claude Managed Agents and organization resources.

**"State only records IDs."** State also keeps system prompts, memory content and inline skill files, unencrypted. It belongs in an encrypted backend with access controls. Secrets have their own route: write-only arguments, recognizable by the `_wo` ending.

**"A destroyed workspace can be brought back."** Destroying one archives it for good, and its API keys end with it. Destroying an `anthropic_skill` is similarly broad, since every version of the skill is deleted.

**"Deletion protection covers everything."** The `deletion_protection` setting is on by default where it exists, but some resource types lack it. For a protected resource, both destroying and replacing fail until an earlier, separate apply has switched protection off. That makes two applies, and the user should see the plan and agree before either one runs.

**"Applying the configuration starts the agent working."** Terraform creates no sessions. They come from the application, or from a deployment running on its schedule. The configuration hands over the necessary IDs, for instance for an agent labeled `assistant` and an environment labeled `dev`:

```hcl
output "agent_id" { value = anthropic_beta_agent.assistant.id }
output "environment_id" { value = anthropic_beta_environment.dev.id }
```

**"The same types work on Amazon Bedrock."** Managed Agents on Amazon Bedrock, selected with `platform = "bedrock"`, has separate types: `anthropic_beta_bedrock_agent` for agents, `anthropic_beta_bedrock_memory_store` for memory stores and `anthropic_beta_bedrock_memory` for memories. A Bedrock configuration uses only the Amazon Bedrock types.